In a large monorepo, Tomás keeps a check script at the top level and has Claude Code trigger it after tool calls. It works until Claude changes into `packages/web`, after which his automation looks for the script relative to the wrong folder.

His automation is a hook, a command that Claude Code runs at lifecycle events with JSON on stdin, and it reads `cwd`, the working directory at the moment of invocation. The steadier field is `session_root_dir`: the absolute path of the directory that the session works from, such as its worktree. It stays the same after Claude runs `cd`.

```python
import json, os, sys

root = json.load(sys.stdin)["session_root_dir"]
script = os.path.join(root, "check.sh")
```

The field requires Claude Code v2.1.359 or later. For a subagent's own worktree, read `cwd` instead. Claude can move the session itself, so the path doesn't show that Tomás approved the directory.